claim-chart, included in the Litigation Legal plugin for Claude, builds or reviews an element chart. The chart can be a patent claim chart, for infringement, invalidity or review, or it can be a civil element chart for any cause of action or defense. The listing says every cell is pin-cited, meaning cited to a specific location, and that the tool provides gap detection.